**How do I see which groups have their own access rule for a plugin?**

*We publish an organization-owned plugin in Claude Enterprise, and I've lost track of the per-group settings. Python preferred.*

List the plugin's installation settings with the Plugins API endpoint `GET /v1/organizations/plugins/{plugin_id}/installation_settings`. The Python SDK fetches additional pages automatically:

```python
settings = client.organization.plugins.installation_settings.list(
    "plugin_01Hq3vX8kZcN2mB7pR4tY9wL"
)
for setting in settings:
    print(f"{setting.plugin_id}: {setting.installation_preference}")
```

Results are ordered by `created_at` descending. They include each group's setting and the plugin's own organization-wide setting, which is absent while the plugin inherits its marketplace's default. To narrow the list, filter by `target_type`, using `rbac_group` for groups or `organization` for the organization-wide entry. The call needs an Enterprise Admin API key with the `read:plugins` scope.